New users get familiar with how Claude responds by opening with straightforward questions. They get better help by adding detail, since Claude assists better as a request becomes more specific. A first answer need not be the last, because prompts can be refined and follow-up questions asked. Trying varied tasks is also encouraged, up to treating Claude as a collaboration partner on more involved projects. Anthropic labels these four getting-started tips start simple, be specific, iterate, and explore.